**Pull request: make the release job fail on conflicting agent edits**

**Summary.** This change affects the job that publishes our agent configuration to Claude Managed Agents (beta, `anthropic-beta: managed-agents-2026-04-01`). The job calls UpdateAgent, `POST /v1/agents/{agent_id}`, which changes the saved agent.

**Before.** The request had no `version` field. The field is optional, and without it the update is unconditional and the last write wins. A release could overwrite a colleague's edit with no warning.

**After.** The job records the version that the release was prepared against and adds it to the update body, next to the changed fields:

```json
{"version": 4}
```

A `version` of 1 or higher enables optimistic concurrency, which means that the API checks the supplied value. When it does not match, the response is HTTP 409.

**Handling the 409.** The job stops and prints two lookups for the reviewer: GetAgent (`GET /v1/agents/{agent_id}`) for the agent's details and ListAgentVersions (`GET /v1/agents/{agent_id}/versions`) for its versions. It does not retry without `version`, because that would bring back the overwrite. A manual `--force` flag omits the field for anyone who wants last-write-wins on purpose.

**Also removed.** An old step used UpdateAgent to try out a new MCP server for one debugging session. That edited the saved configuration, which was the wrong target. The debugging script now calls UpdateSession (`POST /v1/sessions/{session_id}`) with `agent.mcp_servers`. UpdateSession can change `agent.tools` in the same way. Either change is an override local to that session, and the session must be `idle`, so the script waits for that state first.